A customer-support bot runs fine on its author's laptop but errors out inside a fresh container. The code creates a bare `AnthropicAWS()`, the Python SDK's beta client for Claude Platform on AWS, and the container has none of the laptop's shell variables.

The client takes its region from `AWS_REGION` and its workspace from `ANTHROPIC_AWS_WORKSPACE_ID`. It fails with an error when no workspace ID can be found, or when it needs a region and finds none. Setting both variables in the container fixes this. Alternatively, values passed at creation override the environment:

```python
from anthropic import AnthropicAWS

my_workspace = "..."  # your workspace ID
client = AnthropicAWS(aws_region="us-west-2", workspace_id=my_workspace)
```

Other SDKs spell the options differently. TypeScript and PHP use `awsRegion` and `workspaceId`, while Go uses `AWSRegion` and `WorkspaceID`.